# Worked example: a short-lived Managed Agents job in Go

A Go program has an open Claude Managed Agents session (`session`), the environment it was created with (`environment`), and an uploaded CSV (`file`). All calls below use the beta namespace of the Anthropic Go SDK.

Partway through, the agent needs the CSV. The program attaches it to the running session as a resource and gets back an ID of the form `sesrsc_01ABC...`.

```go
resource, err := client.Beta.Sessions.Resources.Add(ctx, session.ID, anthropic.BetaSessionResourceAddParams{
    BetaManagedAgentsFileResourceParams: anthropic.BetaManagedAgentsFileResourceParams{FileID: file.ID},
})
if err != nil {
    panic(err)
}
fmt.Println(resource.ID)
```

To see what the session now holds, the program lists its resources and prints the `ID` and `Type` of each item in `listed.Data`.

```go
listed, err := client.Beta.Sessions.Resources.List(ctx, session.ID, anthropic.BetaSessionResourceListParams{})
if err != nil {
    panic(err)
}
for _, entry := range listed.Data {
    fmt.Println(entry.ID, entry.Type)
}
```

With the job done, the session is deleted by its ID.

```go
_, err = client.Beta.Sessions.Delete(ctx, session.ID, anthropic.BetaSessionDeleteParams{})
```

The environment remains. `client.Beta.Environments.List(ctx, anthropic.BetaEnvironmentListParams{})` lists environments, and `client.Beta.Environments.Get(ctx, environment.ID, anthropic.BetaEnvironmentGetParams{})` fetches this particular one. What happens next depends on other sessions. If colleagues still have sessions on it, archiving makes it read-only without stopping them. Deleting it requires that no session reference it at all.

```go
// Other sessions still use it
_, err = client.Beta.Environments.Archive(ctx, environment.ID, anthropic.BetaEnvironmentArchiveParams{})

// Alternative: nothing references it
_, err = client.Beta.Environments.Delete(ctx, environment.ID, anthropic.BetaEnvironmentDeleteParams{})
```